Four default color schemes are available for Zoom's ready-made video interface: light, dark, blue and green. A developer picks one through `defaultTheme`, and can supply background images as a list of objects pairing a `url` with a `displayName`. In the Zoom Video SDK UI Toolkit these settings are the `theme` option and the `virtualBackground` option, with its `virtualBackgrounds` array, inside `featuresOptions`; each also has `enable`. The Zoom plugin in Anthropic's knowledge-work-plugins repository shows these shapes in its pre-built video UI guide.

```javascript
const config = {
  // ... other config
  featuresOptions: {
    theme: { enable: true, defaultTheme: 'dark' },
    virtualBackground: {
      enable: true,
      virtualBackgrounds: [{ url: '/bg1.jpg', displayName: 'Office' }]
    }
  }
};
```